The table endpoints in the BigQuery REST API, as listed by the bigquery-api skill of the bigquery plugin (anthropics/claude-tag-plugins), sit under `/projects/{p}/datasets/{d}/tables`, where `{p}` is the project and `{d}` the dataset. On that collection path, `GET` lists lightweight summaries and accepts `maxResults` and `pageToken`, while `POST` creates a table. Adding a table ID `{t}` gives four more operations:

```
GET    /projects/{p}/datasets/{d}/tables/{t}   # full metadata
PATCH  /projects/{p}/datasets/{d}/tables/{t}   # partial update
PUT    /projects/{p}/datasets/{d}/tables/{t}   # full replace
DELETE /projects/{p}/datasets/{d}/tables/{t}   # delete
```